**Token counting endpoint and image limits**

The Claude API's Token counting endpoint estimates what an image costs in tokens by looking at its dimensions, without fully processing the image. A successful count therefore says nothing certain about whether the image falls within the request limits of the Messages API. The same image can be counted without error and then rejected when you send it in a Messages request.